**Q: Is there a browser action in the Claude Messages API for selecting a whole line of text with the mouse, without dragging across it?**

The browser toolset's `triple_click` action is the one to look at. It performs a triple left-click, which typically selects a line or paragraph. The word "typically" matters: that selection is the usual result, not a guarantee.

The click can land at a viewport coordinate, meaning a pixel position in the browser viewport, or on an element by reference. A reference such as "ref_7" comes from a prior `read_page` or `find` result, is scoped to the tab that produced it, and becomes stale after navigation or a major re-render. The input type is `BrowserTripleClickInput`.